A solutions architect is sketching an agent that will search a repository, edit some files, run the tests and look things up online. Before she budgets time for writing those abilities herself, she wants to know what is already available.

An agent built with the Claude Agent SDK can use various tools. The SDK's TypeScript Hello World example names these, in five groups:

- File operations: `Read`, `Write`, `Edit`, `MultiEdit`, `NotebookEdit`
- Search: `Glob`, `Grep`, `WebSearch`
- Execution: `Bash`, `Task`
- Utilities: `TodoWrite`, `WebFetch`, `BashOutput`, `KillBash`
- Planning: `ExitPlanMode`

She gives her agent the ones that it needs by naming them in `allowedTools`, the `query()` option that holds an array of tool names the agent can use:

```typescript
options: {
  allowedTools: ['Read', 'Edit', 'Grep', 'Bash', 'WebSearch']
}
```